The news desk and the puzzles desk at a local paper both build tools on Claude, and each editor wants only their own developers to manage that desk's batches and files. Someone suggests one workspace per desk.

In Claude Models on Google Cloud (Anthropic managed), the Claude API reached through a Google Cloud project, that won't separate them, because IAM roles are granted on the project and apply to all of its workspaces. The fix is one Google Cloud project per team.

Each project has its own Anthropic organization, so setup is repeated in every project from step 2, enabling the services. Step 1, subscribing in Google Cloud Marketplace, isn't part of the repeat.

```bash
gcloud services enable claude.googleapis.com \
  anthropic-managed-claude.cloudpartnerservices.goog \
  --project=my-project-id
```

Next comes setting up the Anthropic organization, which starts with **Activate** on the Claude page in the Google Cloud console.